**Getting alerted when Claude Code is waiting for permission**

The right hook depends on the kind of prompt. When a sandboxed command makes a network request, the signal comes from a `Notification` hook of type `permission_prompt`, since the dedicated permission event doesn't fire for that prompt. Notifications of this type arrive only once a prompt has gone unanswered for roughly six seconds. For an alert at the instant Claude asks to use a tool, with no such delay, register a `PermissionRequest` hook.